# Questions and answers: clearing a call-logging backlog with Claude in Chrome

*I have a week of unlogged calls and a pipeline meeting on Monday. Can Claude in Chrome handle that many?*

Yes. Claude in Chrome logs calls from Google Calendar to Salesforce for a single day or for a backlog, and it can process several days of external meetings at once. Log into both sites in Chrome first, then send a request like this:

```text
I've fallen behind on logging. Can you do this for all my external meetings from the past week? I'll review everything before our Monday pipeline meeting.
```

You still provide notes on what each call covered, and you review the drafts before Claude creates the records.

*Some people from last week aren't in Salesforce. Do I add them first?*

That isn't necessary. Claude can create a contact for an attendee who doesn't exist in Salesforce yet and link the call activity to the new record in a single step. You might give the person's title yourself and tell Claude to pull the remaining details from the email signature in the calendar invite.

*Why does Claude ask before opening a site, and can I reduce the prompts?*

Claude in Chrome requests permission before visiting new sites. You can grant site-level permissions for websites that you trust, which lets Claude work without repeated approvals on those specific domains.

*How do I avoid falling behind again?*

Save the prompt that worked as a shortcut by clicking the shortcut icon beneath it. There are two ways to run the saved workflow: set a schedule for when it should run next, or trigger it manually by typing "/" and choosing the shortcut.